A veterinary clinic's dashboard keeps one log row per discharge note that Claude drafts. Its Python backend opens a row on the first chunk of text and closes it after two quiet seconds, so a slow reply sometimes becomes two rows.

The Claude API already marks both ends of a streamed reply. A stream opens with `message_start`, which contains the message metadata, and ends with `message_stop`, which signals that the message is complete. Each fires exactly once, so a row opened on the first and closed on the second matches one reply.

```python
for event in client.messages.create(
    model="claude-opus-5-6",
    max_tokens=64000,
    messages=[{"role": "user", "content": "Draft a discharge note"}],
    stream=True,
):
    if event.type == "message_start":
        print("open row")
    elif event.type == "message_stop":
        print("close row")
```

Passing `stream=True` to `messages.create()` in the Python SDK gives this raw event iterator, without accumulating a final message.